**Undeclared additions and broken repository rules in C# SDK reviews**

When a pull request to the Anthropic SDK for C# adds a public name, a parameter or an option and its description never lists the addition, the reviewer raises it as Important. Code that breaks a rule in the repository's `CLAUDE.md` gets the same label, and the report must quote the rule itself. These two instructions come from `REVIEW.md`, the code-review file in the GitHub repository anthropics/anthropic-sdk-csharp.